According to the Change Playbook in the ad-manager skill of Anthropic's small-business plugin, an ad budget should be increased when three conditions hold: cost per result is stable or improving, frequency (how often the same person sees the ad) is under 3, and the campaign has 30+ days of history. Each increase should be no more than 20-30%. Larger jumps reset the ad platform's learning, and results get worse before they get better. Claude is told to explain this, since the owner will otherwise ask why not double the budget.